No data sources have to be wired up and no infrastructure has to be stood up to get a shareable page out of a coding session, Anthropic said on June 18, 2026. The material is already present in three places: the conversation, the codebase and the connectors. That full session context is what Claude Code draws on when it builds an artifact, its term for a live, interactive web page of work in progress.